Elena owns a furniture workshop. On a call, a hotel buyer raised the order size, pushed the signing back and brought in a colleague. Elena wants her HubSpot record to reflect this, but she wants to see each change before it is saved.

The `crm-autopilot` skill in Anthropic's Small Business plugin works that way. Its reference file, `hubspot-fields.md`, permits writes to deal fields only on the cleanup path and only with approval. For `hs_next_step`, `closedate` and `amount`, the rule is the same: "Propose updates; write only with explicit user approval". For contact associations, the skill proposes adding missing deal participants and writes only with approval.

In Elena's case, a cleanup could yield proposals for a new `amount`, a later `closedate`, an updated `hs_next_step` and the buyer's colleague added as an associated contact. None of them is written until she approves it.